**The Cookbook's evaluator-optimizer loop gives up after a few tries, or on FAIL, right?**

Neither. In the Claude Cookbook recipe (December 2024), which alternates a generating LLM call with an evaluating one, the Python function `loop(task, evaluator_prompt, generator_prompt)` makes a first attempt and then enters `while True`. Each pass starts like this:

```python
while True:
    evaluation, feedback = evaluate(evaluator_prompt, result, task)
    if evaluation == "PASS":
        return result, chain_of_thought
```

That `return` is the only exit, and it hands back the final result along with `chain_of_thought`, the record of all attempts. Every other verdict, including FAIL and NEEDS_IMPROVEMENT, leads to a new generation. Be aware that the recipe sets no maximum iteration count, so it keeps running until the evaluator outputs PASS.